# Code review: a `documents` MCP server for Claude Code

**Change under review.** The author built a custom MCP (Model Context Protocol) server so that Claude Code can read PDF and Word documents. The server starts with `uv run main.py` and exposes one tool, `document_path_to_markdown`. The setup notes contain this line:

```bash
claude mcp add documents uv run main.py
```

**Comment 1: registration line.** This is correct. `documents` is the name under which the server is registered, and `uv run main.py` is the command that starts it.

**Comment 2: choice of component.** An MCP server can expose three main kinds of functionality to Claude: Tools for taking actions, Prompts for templates and Resources for accessing data. The author exposed the conversion as a Tool, the component meant for actions.

**Comment 3: who controls what.** The author's notes call the tool "user-controlled". Please fix that label. In MCP, Tools are model-controlled. The user-controlled component is Prompts, and Resources are application-controlled.

**Comment 4: manual test.** The test request reads "Convert the tests/fixtures/mcp_docs.docx file to markdown". It is fine that the tool's name is absent from the wording. Given that request, Claude Code automatically uses the custom `document_path_to_markdown` tool, reads the document and returns its contents converted to markdown.

**Verdict.** Approve once the label in comment 3 is corrected.